**A 404 from a correct URL**

Tomás, an automation engineer at a Claude Enterprise retailer, writes a script to list the outside servers his company has connected to Claude. It gets `404` every time. He rechecks the path for typos, finds none, and starts to suspect the route doesn't exist.

The path is fine; a header is missing. Every request to List Connectors (`GET /v1/organizations/connectors`), part of the beta Connectors API, must include `anthropic-beta: ce-connectors-2026-09-16`. Without it, the API answers `404`, exactly as if the endpoint did not exist, so the status code gives no hint about the header. The corrected request:

```bash
curl https://api.anthropic.com/v1/organizations/connectors \
    -H 'anthropic-version: 2026-10-21' \
    -H 'anthropic-beta: ce-connectors-2026-09-16' \
    -H "Authorization: Bearer $ANTHROPIC_API_KEY"
```

The Connectors API serves Claude Enterprise organizations only, and is unavailable to Claude Platform (Claude Console) organizations or those with HIPAA readiness enabled.